**Row summaries in Claude Code agent view**

A row summary is the single line of text beside each session name in agent view, the research-preview screen that `claude agents` opens for Claude Code background sessions. A Haiku-class model generates it. Its job is to report what the session is doing, what it needs, or what it produced, so you don't have to open the transcript. On a working row, the summary carries what the session says it's doing. On a blocked row, it carries the question the session is asking you.